A freelance developer is reading through a hiring workflow for a client who runs a dental practice. She notices a step that looks for a sign-in page before any offer letter is uploaded, and she asks why it is needed when a signed-out user would presumably see an obvious error.

The `gotchas.md` file of the job-post-builder skill, part of Anthropic's small-business plugin, says that error does not come. According to the file, DocuSign redirects unauthenticated sessions, meaning sessions with nobody logged in, silently. Browser automation that skips the login check then tries to click UI elements that don't exist, and it "fails mid-flow with no clear error."

The file's remedy is to look first. Immediately after navigating to DocuSign, Claude is to check for a login screen, and if a prompt appears, to pause, ask the user to log in and wait for confirmation.